While reviewing a concert venue's booking system, a developer assumes that the agent reading promoters' uploads is walled off from the agent that reserves dates. Both run in the same multiagent session on Claude Managed Agents (beta).

That wall is partial. Every agent in one multiagent session works in the same sandbox, with the same files and the same vault credentials. Dividing reading from acting inside the session keeps apart only each agent's tools and its conversation.

For firmer separation, run two sessions, and give each its own environment and its own vault. One session reads the uploads, and the other makes the reservation. The application sits between them and hands over only fixed fields, such as a booking ID and a date, instead of relaying free text from the uploads.